**How to request schema-shaped JSON from the Claude Messages API**

JSON outputs are the structured outputs feature that controls the format of Claude's response. These steps set them up with the Claude Python or TypeScript SDK.

1. **Pick the method.** `client.messages.parse()` is the recommended call, because it validates the response against your schema automatically. If you call `messages.create()` directly, supply the schema as `output_config: {format: {...}}`.

2. **Use the right parameter name.** At the API level, the canonical parameter is `output_config.format`. Some SDK methods, `.parse()` among them, also accept `output_format` as a convenience parameter.

3. **Close every object.** Each object in the schema needs `additionalProperties: false`, and no other value for that keyword is supported. Nested objects need it too:

```json
{
  "type": "object",
  "properties": {
    "title": {"type": "string"},
    "author": {
      "type": "object",
      "properties": {"name": {"type": "string"}},
      "required": ["name"],
      "additionalProperties": false
    }
  },
  "required": ["title", "author"],
  "additionalProperties": false
}
```

4. **Know what the SDK rewrites.** When the schema comes from a Pydantic model (Python) or a Zod schema (TypeScript), the SDK strips constraints that structured outputs don't support, such as `minLength`, from the schema that it sends. It then checks those constraints client-side. A raw schema placed in `output_config` gets no such treatment and reaches the API unchanged, so remove unsupported constraints from it yourself.